**Model requests that lack trace context on cloud providers**

On Amazon Bedrock, Google Cloud's Agent Platform or Microsoft Foundry, Claude Code's model requests carry no W3C trace context by default, even with beta tracing on. The same holds for Claude Platform on AWS once `ANTHROPIC_AWS_BASE_URL` is set. Conversation and subagent requests sent straight to the Anthropic API do get it, as do those to Claude Platform on AWS when that variable is unset. The context is the `claude_code.llm_request` span's, sent in the `traceparent` header, and the setting that adds it on the other routes is `CLAUDE_CODE_PROPAGATE_TRACEPARENT`.

```bash
CLAUDE_CODE_PROPAGATE_TRACEPARENT=1 claude
```